**Q: Claude Tag Slack workspaces in the Rust SDK: endpoints and return types?**

The Anthropic Rust SDK covers them with the beta resource `client.beta().organization().claude_tag().slack_workspaces()`. To read one workspace, call `retrieve(SlackWorkspaceRetrieveParams)`, which sends `GET /v1/organizations/claude_tag/slack_workspaces/{id}`. Changing it goes through `update(SlackWorkspaceUpdateParams)`, a `POST` to that same path. Both give back a `BetaClaudeTagSlackWorkspace` when awaited. For the collection, `list(SlackWorkspaceListParams)` sends `GET /v1/organizations/claude_tag/slack_workspaces` and returns `Page<BetaClaudeTagSlackWorkspace>`, a page of workspaces rather than a single one.

```rust
// params: SlackWorkspaceListParams
client.beta().organization().claude_tag().slack_workspaces().list(params).await
```